Turn three points back to turn two, and turn two points back to turn one: prompt cache diagnostics on the Claude API chain a conversation this way. A Go program keeps the latest response and puts its ID into the next request, sending `Diagnostics` on every turn, including the first, which uses an explicit null. The Claude Go SDK field that carries the link is `PreviousMessageID`.

```go
// previous is the response from the prior turn
Diagnostics: anthropic.DiagnosticsParam{
    PreviousMessageID: anthropic.String(previous.ID),
},
```